An animation studio estimated one hour to move its shot-tracking agent from Anthropic's containers onto its own hardware: change one setting, keep everything else. Today each job attaches a storyboard spreadsheet, a GitHub repository of pipeline scripts, and notes that persist between jobs.

The estimate misses those attachments. In Claude Managed Agents they are session resources of type `file`, `github_repository` and `memory_store`. Switching the environment from `config: {type: "cloud"}` to `config: {type: "self_hosted"}` creates a self-hosted sandbox, where tools execute in a container the studio controls, and resource handling does not carry over unchanged. Mounting `file` and `github_repository` resources works differently there, and memory stores behave differently too.

All three of the studio's attachments are affected, so the plan should include reviewing and testing each one in the self-hosted sandbox rather than assuming the cloud behavior.